Three days after the annual gala, the events manager at an animal shelter has two questions from her director. How did the evening do, and what payouts have gone through across the shelter's other appeals? The shelter runs its fundraising on Givebutter.

The Givebutter app for Claude covers both questions. It can look up donations, transactions and payout activity across a nonprofit's campaigns, and it can check how a campaign, an event or a fundraising page is performing. With the shelter's Givebutter account connected to Claude, the manager asks how the gala is performing and then asks about payout activity across the campaigns. Claude retrieves the answers directly from the live Givebutter data, limited to what her connected account can see.